**At what moments does the platform actually compare spend to my cap? Asking because some of my tools run asynchronously.**

For a budgeted session in Claude Managed Agents (beta), the platform checks the consumed list cost (spend at public list rates) before each model request, and once the cap is reached every thread pauses before its next request. A session with async tools gets a second checkpoint: the cap is also checked before each tool call, and new calls don't run once the session has reached it. That doesn't freeze the total on the spot. Open work can keep adding to list cost until it ends, and this includes a call that you allow at the cap. Expect the figure to move a little further after new calls are blocked.